**Q: Any extra CMEK steps for a Legacy ZDR organization?**

Yes, two, both during the attach step on Claude Platform. In an organization with legacy zero data retention (Legacy ZDR), attaching a customer-managed encryption key (CMEK) goes like this on the Data retention page of the Claude Console:

1. Select the workspace from the dropdown menu at the top.
2. Select **Standard data retention**. The **Encryption key** setting appears only after this.
3. Choose your AWS KMS key and click **Save**.
4. Click **Accept** on the data retention terms.

The usual confirmation that you read the CMEK documentation still applies, and so does the usual warning: an attached key can't be removed from the workspace or replaced.